**My Claude Managed Agents agent has an `effort` level configured. If I swap the model for one session through `agent_with_overrides`, my effort setting still applies, right?**

It doesn't. In the Managed Agents beta, `agent_with_overrides` is the form of a session's `agent` field that changes agent settings for that session alone. When it contains a `model` override, the `effort` stored on the agent isn't carried over. An override that leaves `effort` out runs at the default effort level of the model named in the override.

An `effort` written inside the `model` override is applied. So if you want the session to keep the level you chose on the agent, repeat that value in the override's `model` object alongside `id`. You can also put a different level there when this session needs one.